**Q: I saw there's an iMessage plugin for Claude Code. I assume I need to host some relay server for it?**

No. The iMessage plugin in Anthropic's `claude-plugins-official` repository needs no external server, and there is no background process for you to keep alive. It is one of Anthropic's channel plugins, alongside Discord, fakechat and Telegram, and its job is to connect iMessage to your Claude Code assistant. It works with what is already on the Mac: it reads the Messages database at `~/Library/Messages/chat.db` and sends through Messages.app using AppleScript. The platform limit is strict, though, because the plugin is macOS only.